Tomás is a freelance web developer who runs an agent for six clients, each in a separate folder. His small dashboard shows earlier conversations from all six mixed together, and the list is far longer than the screen.

Two options of `listSessions()`, the TypeScript Agent SDK function that lists past sessions, solve both problems. `options.dir` is a string naming the directory whose sessions should be listed. `options.limit` is a number that caps how many sessions come back. Both default to `undefined`, and leaving out `dir` returns sessions across all projects, which explains the mixed list that Tomás sees.

```typescript
import { listSessions } from "@anthropic-ai/claude-agent-sdk";

const sessions = await listSessions({ dir: "/path/to/project", limit: 5 });
```

With a client's folder in `dir` and `limit: 5`, each panel of his dashboard shows at most five sessions for that client. He can still omit `dir` for an overview page.